Mei is wiring an agent into her design studio's tools. She wants to register a service login from Python and then see every login she has registered for that group, but she has been hunting for a top-level method to do it.

The Anthropic Python SDK nests beta credentials under vaults, so each call names the vault that the credentials belong to. The resource is `client.beta.vaults.credentials`, and `vault_id` is the first argument for both creating and listing:

```python
credential = client.beta.vaults.credentials.create(vault_id, **params)
credentials = client.beta.vaults.credentials.list(vault_id, **params)
```

`create` sends POST /v1/vaults/{vault_id}/credentials and returns a `BetaManagedAgentsCredential`. `list` sends GET to that same path and returns `SyncPageCursor[BetaManagedAgentsCredential]`. Mei needs a vault's ID before making either call, and vaults themselves are created with `client.beta.vaults.create(**params)`.